**Listing external keys on Claude Platform on AWS**

*We use Claude Platform on AWS. I assumed I'd list external keys by calling `api.anthropic.com` with a bearer token like everyone else. Is that right?*

The request is different on Claude Platform on AWS. It goes to a regional `aws-external-anthropic` host, is signed with AWS SigV4 using your AWS credentials, and includes an `anthropic-workspace-id` header that carries your workspace ID:

```bash
curl https://aws-external-anthropic.$AWS_REGION.api.aws/v1/organizations/external_keys \
    -H 'anthropic-version: 2026-10-21' \
    --aws-sigv4 "aws:amz:$AWS_REGION:aws-external-anthropic" \
    --user "$AWS_ACCESS_KEY_ID:$AWS_SECRET_ACCESS_KEY" \
    -H "x-amz-security-token: $AWS_SESSION_TOKEN" \
    -H "anthropic-workspace-id: $ANTHROPIC_AWS_WORKSPACE_ID"
```

The `--aws-sigv4` and `--user` options handle the signing, and the session token travels in `x-amz-security-token`. The path, `/v1/organizations/external_keys`, matches the List External Keys path on the Claude API.